**Our domain claim's migration date seems to have moved, and none of our admins touched it. Is there an audit record of that?**

Yes. Query the Compliance API activity feed, `GET /v1/compliance/activities`, for the activity type `domain_claim_deadline_updated`. It is recorded when Anthropic staff or an automated process moves the migration deadline of a pending domain claim.

The record names the claim in `domain_claim_id` (a value like "dclm_01Ab...") and gives the direction in `action`: `"extended"` means the deadline moved later, `"shortened"` means it moved earlier, and `"unspecified"` is the third possible value. Two date-time fields show the dates themselves. `previous_deadline_at` holds the deadline before the change, and `deadline_at` holds the deadline after it. Both are optional and can be null, so your code should handle records that lack them.